**Q: What happens if a vendor contract contains the one term our team will never sign?**

Step 2 of the `vendor-agreement-review` skill in Anthropic's commercial-legal plugin has Claude check the playbook's "one thing", the team's deal-breaker, first. If it is present, the memo carries this block:

```markdown
## ⛔ DEAL-BREAKER PRESENT

**Section [X.X]** contains [the deal-breaker]. Per the team playbook, this is a
hard no. Recommend:

- [ ] Push back — propose [specific alternative language]
- [ ] Walk — if counterparty won't move, we don't sign

Detailed review below is provided for completeness but is moot unless this is
resolved.
```

The block cites the contract section number, recommends either pushing back with specific alternative language or walking away if the counterparty won't move, and marks any detailed review as moot until the deal-breaker is resolved.